Ravi administers his company's AWS account, and his team uses Claude Platform on AWS. He has AWS credentials in his shell and a colleague's snippet for looking up an environment, but that snippet targets `api.anthropic.com` with a bearer key.

On Claude Platform on AWS, the beta Get Environment endpoint, which retrieves one environment by ID, uses a regional host and SigV4 request signing:

```bash
curl https://aws-external-anthropic.$AWS_REGION.api.aws/v1/environments/$ENVIRONMENT_ID \
    -H 'anthropic-version: 2026-10-21' \
    -H 'anthropic-beta: managed-agents-2026-04-01' \
    --aws-sigv4 "aws:amz:$AWS_REGION:aws-external-anthropic" \
    --user "$AWS_ACCESS_KEY_ID:$AWS_SECRET_ACCESS_KEY" \
    -H "x-amz-security-token: $AWS_SESSION_TOKEN" \
    -H "anthropic-workspace-id: $ANTHROPIC_AWS_WORKSPACE_ID"
```

The region appears twice, in the hostname and in the `--aws-sigv4` value. The access key pair goes in `--user`, the session token in `x-amz-security-token`, and the workspace ID in the `anthropic-workspace-id` header.